**If `enabled` is missing from my Claude Tag Terraform settings, does Claude end up on or off?**

Either can happen. The Anthropic Terraform provider clears an omitted `enabled`, and the channel or workspace inherits it. Claude is on when no settings level sets `enabled`, so the result depends on the stored and inherited values:

- **Stored `false`:** Clearing it turns Claude on, unless the inherited value is `false`.
- **Stored `true`:** Clearing it turns Claude off if the inherited value is `false`.

To keep Claude off, state it in `settings`:

```hcl
enabled = false
```

Claude Tag's API is a beta available only to Claude Enterprise organizations.